A game studio's narrative agent keeps character backstories in memory. A tidy-up command wipes every hidden file in the folder, and afterward new backstory edits stop reaching the store. The folder is also still on disk after the session is over.

The deleted file was `.anthropic-memory-store`. In self-hosted sandboxes for Claude Managed Agents (beta), the worker downloads each attached memory store into a directory under `/mnt/memory/`, and each such directory holds this marker file linking it to its store.

When the marker is absent or modified and the directory still contains files, the worker stops doing two things. It does not sync the directory, and it does not remove the directory on finishing with the session. The leftover matters because a worker fails a work item if anything already exists at a store's path. The studio should change its cleanup to leave `.anthropic-memory-store` untouched.